After updating Claude Code, a team lead at a game studio notices a startup notice about one of the team's pre-approved git commands. She assumes that the flagged entry has been switched off and plans to tidy it up next month.

Nothing was switched off. The notice is Claude Code's "has a wildcard before the rest of the command" warning, raised for `Bash` allow rules such as `Bash(git -C * status *)`. It exists so that she can narrow a rule whose wildcard is broader than she intended. Claude Code keeps the rule and changes nothing about how it matches, so the `*` still matches any options inserted at that position and approves them without a prompt. The broad rule stays in effect until someone edits it, for example by replacing it with `Bash(git status *)`.